For closes, companies, deployments and firms, a fund manager working in Claude has two tools per subject. The get tool takes the singular noun in its name and the list tool takes the plural:

```
get_close       list_closes
get_company     list_companies
get_deployment  list_deployments
get_firm        list_firms
```

All eight are part of the AngelList plugin, the Claude marketplace listing built on AngelList MCP (Model Context Protocol).